The shared responsibility model for self-hosted Claude Managed Agents (beta) sandboxes identifies five things that Anthropic cannot do for you. It cannot know that your environment service key, `ANTHROPIC_ENVIRONMENT_KEY`, leaked. It cannot verify your worker build. Isolating tools inside your sandbox is beyond it, as is enforcing a permission policy against code on the worker's host. Finally, it cannot enforce data retention in your environment. What Anthropic does secure is session and work queue integrity, multitenant isolation, and agent-context minimization.